Before a Claude Code session announces that a change to his ticketing app is finished, Dmitri wants something to launch the app, try the change and tell him what happened, while leaving the code alone.

Anthropic's AI-native SDLC playbook (August 21, 2026) gives an example subagent for this job. A subagent is a helper inside a session with its own context window and tool limits. The file is `.claude/agents/verifier.md`:

```
---
name: verifier
description: Runs the app and checks the change works before the session
  reports done
tools: Bash, Read
---
Start the app with make run. Exercise the changed behavior and the two
nearest neighboring flows. Report what you ran, what you saw, and any
behavior that does not match plan.md. Do not fix anything; report only.
```

The frontmatter lists two tools, `Bash` and `Read`. The instructions extend the check past the change to the two nearest neighboring flows, use `plan.md` as the standard for expected behavior, and limit the verifier to reporting.